Seven tools come with Claude's connection to SharePoint, OneDrive, Outlook, and Teams. Five of their names end in `_search`: `sharepoint_search`, `sharepoint_folder_search`, `outlook_email_search`, `outlook_calendar_search`, and `chat_message_search`. The other two are `find_meeting_availability` and `read_resource`. Together they make up the full tool list shown for the Microsoft 365 plugin on the Claude marketplace.